**Can someone give me a curl one-liner to test a telemetry destination on the Claude API? I'm not sure what JSON body it wants.**

It wants no body at all. The beta Test a Telemetry Destination endpoint is called with an empty POST, marked by `Content-Length: 0`:

```bash
curl https://api.anthropic.com/v1/organizations/telemetry_destinations/$DESTINATION_ID/test \
    -X POST \
    -H 'Content-Length: 0' \
    -H 'anthropic-version: 2026-10-21' \
    -H "Authorization: Bearer $ANTHROPIC_API_KEY"
```

Set `DESTINATION_ID` to the destination's ID, which starts with `tdst_`, and `ANTHROPIC_API_KEY` to your key, which travels as a bearer token. Read `result.type` in the reply to see whether the destination accepted the test span.